A field geologist built a sample log with Claude and installed it on her laptop as a desktop program. Next week she heads to a remote site with no internet connection, and she plans to open the log there each evening. It has its own icon and window, so she assumes it will launch anywhere.

It won't open at the site. Apps made with "Install as app," the beta feature in Claude for Mac and Windows that turns a Claude artifact into a desktop app, have two conditions for opening: the user must be online, and the user must be signed in to Claude. The app uses her Claude account and has no separate login of its own.

Both conditions apply together. Back at base with a working connection, she still has to be signed in to Claude before the sample log will open.